**Quote marks inside a captured ID**

If a shell variable filled from Anthropic's `ant` CLI holds a JSON string with its quotes, the quotes travel into the next command that uses it. Unquoted, jq-style output avoids this, and the flag that produces it is `-r` (`--raw-output`). Combine it with `--transform`, whose GJSON path chooses the field. This beta Managed Agents example creates an agent and reuses its ID:

```sh
AGENT_ID=$(ant beta:agents create --name "My Agent" --model '{id: claude-sonnet-5-6}' \
  --transform id -r)
ant beta:agents retrieve --agent-id "$AGENT_ID"
```